**I've shipped plenty of WKWebView apps, but this is my first with Zoom Virtual Agent. Where should link handling live, and where can links open?**

Put it in the navigation delegates. That is where the integration model of the `virtual-agent/ios` skill, from the partner-built Zoom plugin in Anthropic's knowledge-work-plugins repository, says a Zoom Virtual Agent iOS app handles URL behavior.

The skill names three destinations for a link: `in-app`, `SFSafariViewController`, or the system browser. URL routing policies are one of the uses listed in the skill's description. Avoid building your routing around the `openURL` command, because the skill calls it deprecated and says support for it should be kept as a fallback only.